**Two authors, two channels: operator text and user text between Claude's tool calls**

While Claude works through tool calls, new text can come from two authors: the user, who types something, and the operator, whose application has an updated value or a reminder. On models with preserved thinking, neither may be spliced into content already sent, because that can invalidate later thinking. Each author has its own channel in the Claude API.

The user's words belong in the user message that carries the tool results. Add them before that message is sent, as a text block placed after the final `tool_result`. One exception applies. If the turn used programmatic tool calling, or also called a server tool whose result is still missing, that message may contain `tool_result` blocks only, and the user's text waits for the next user message.

The operator's updated value can travel in a `role: "system"` message, which Claude treats as coming from the operator. Availability depends on platform and model. On platforms that accept mid-conversation system messages, every model with preserved thinking accepts them.

Mixing the channels carries a risk. After tool results, Claude Sonnet 5.5 and Claude Haiku 5.5 can take a user's words in a system message for a prompt injection and ignore them. Claude Sonnet 5.5 can treat the operator's own instructions and reminders the same way when they arrive after every tool result.

Reminders have fallbacks. A reminder clears itself after one turn only with the beta header `mid-conversation-system-clear-at-2026-08-21`. An application without that header sends a plain system message and leaves it in place. Such a message never clears, so reminders accumulate. When the model takes no system messages, the reminder becomes a text block in the user message.